Tool search is for tools and Skills are for instructions; that is the dividing line between these two Claude API agent features. Choose tool search when many tools are available but only a few are relevant to any one request. Choose Skills when the agent has task-specific instructions that Claude should load only when they are relevant. In both cases the fixed context stays small, because detail is loaded on demand.